Choosing GitHub to authenticate with the MCP Registry, a service still in preview, decides how the name of a Model Context Protocol (MCP) server has to begin. After logging in with the command below, publishing a server whose name has a different prefix ends in the error "You do not have permission to publish this server".

```bash
mcp-publisher login github
```

The required start of the name is `io.github.your-username/`, as in `io.github.my-username/weather`.